**Caching a whole conversation history with Claude**

To reuse Claude's work on a multi-turn conversation, a developer does not have to mark each turn separately. One cache breakpoint, meaning `cache_control` set to `{"type": "ephemeral"}` on a block, can go in the latest user message of a Claude API request, and the user and assistant turns before it are cached along with it. The full context up to that spot then becomes reusable by follow-up requests that repeat it identically. This prompt caching behavior is known as cross-message caching.